**Are scope changes to Inference hooks logged?**

*If an admin quietly narrows who gets inspected, would the rest of us ever find out?*

Yes, through your organization's Activity Feed. Inference hooks, the Claude Enterprise feature that holds prompts and tool calls for a verdict from your AI security server, record scoping edits there. Changes to the exclusion list show up as role permission changes, under the names `rbac_role_permission_added` and `rbac_role_permission_removed`, so search for those names when tracing them.

The feed also records changes to the **Inspect** setting, such as moving between **Everyone except excluded roles** and **Only selected roles**, along with changes to which roles are inspected.